**Q: `/claude-api latency-optimize` asked which workload I meant, yet it had already profiled one. Bug?**

That's intended. An open question never holds up reading your code, fetching documentation or profiling. The workflow states the default it chose and starts, so you get findings right away and can redirect it if the assumption was off. Money is handled differently: the default for any spend is always "nothing billed". Timing changes against the Claude API costs real money, so no billed run happens without your yes. A budget you named counts as that yes, covering every run inside it and nothing beyond it.